**Prefix check failure: the model determines the response**

Prefix check failures do not produce one uniform response from the Claude API. The check tests whether the `system`, `tools`, and messages ahead of a returned thinking block are unchanged, on models with preserved thinking. When it fails, the request may be rejected with a 400 error, or it may go through without any error, and the model being called decides which is possible. The defensive design is to write handling for both outcomes.